`claude-lock.json` is the file in which `ant apply` remembers which resources a project's declaration files became. Because of that record, editing an agent's file (such as `agents/sandbox-demo.md`) and running `ant apply` again publishes a new version of the same agent. Anthropic's claude-quickstarts repository ignores `claude-lock.json`, since every reader creates their own resources. The README of its self-hosted Docker demo advises committing the file in a project of your own.